"Explore restaurants and dishes" is the tagline that the Claude marketplace shows for its Uber Eats plugin. Someone who wants restaurant and dish browsing available in Claude can find the listing at claude.com/marketplace/plugins/uber-eats. From there, the Uber Eats plugin can be added to Claude through the link labelled "Add to Claude".